In a pull request for an astronomy club's observing-log assistant, a contributor replaces the hand-written code that dropped the oldest messages. The new request body asks the Claude Messages API to summarize older context by itself, using a `compact_20260112` edit in `context_management.edits`. The reviewer notices that the headers were left untouched.

One piece is missing. This feature, threshold compaction, is in beta, and a Messages API request that uses it must carry the beta header `compact-2026-01-12`. The two strings look alike but go in different places: `compact_20260112`, with an underscore, names the edit in the body, while `compact-2026-01-12`, with hyphens, is the header value.

The Messages API is the only API listed for that header. Managed Agents works differently: there, compaction is always on and keeps the session's history within the context window.